The Enterprise Admin Console, used by Claude Desktop third-party (3P) organizations, can also administer settings for Claude Code in the terminal and in VS Code. Each developer signs in to the organization from Claude Code. While the developer is signed in, Claude Code applies the console's settings as managed settings and sends model requests to the provider or gateway saved on the console's **Connection** page. This needs Claude Code 2.1.336 or later. A computer that has its own Claude Code managed settings ignores the console unless those settings name the organization.